The Escalation rule of `/math-proof:siege` (math-proof plugin, anthropics/claude-plugins-official) tells the judge that the workers, called "engines" in the brief, now have a much larger thinking budget than those of the opening rounds. A wave, meaning one round's set of queries, may hold up to `{CAP}` of them. The judge should use most of that allowance and spend it on the missing statement of its chain, stated in full. Surveys and breadth for its own sake are excluded.